cwc-makers, Anthropic's Claude Code plugin for onboarding the Code-with-Claude Makers Cardputer kit, is licensed under Apache-2.0. Its skill content is vendored, or copied in, from the `moremas/build-with-claude` repository, and that repository is also under Apache-2.0. The plugin and the upstream project that supplies its skill content therefore share one license.